### **Reconnect** for a failed stdio MCP server

**Reconnect**, an option in a server's menu in Claude Code's `/mcp` panel, starts a failed stdio Model Context Protocol (MCP) server again. In an interactive session, Claude Code marks a stdio server as failed when it exits mid-session or fails its first connection, and you restart it with this option. A mid-session exit in a `claude -p` run or an Agent SDK session works differently: Claude Code starts the server again the next time Claude calls one of its tools.